The scverse quality control guidelines in the single-cell-rna-qc skill of Anthropic's bio-research plugin recommend a threshold of 5 MADs (Median Absolute Deviations from the median) for log-transformed count depth, the total counts per cell, and 5 MADs for log-transformed gene counts. The count depth setting is described as very permissive, retaining rare cell populations while still catching extreme outliers such as empty droplets and debris. The log transformation handles the typical right-skewed distribution. Gene count filtering parallels count depth filtering and is most informative when the two are combined.